AI for Science is Anthropic's grant program for ambitious research. Its support takes the form of extra usage credits, which fund months of sustained work. Anthropic says that it has backed hundreds of projects so far, across institutions and scientific domains. Groups on the Claude Team plan for scientists can apply to AI for Science when a project outgrows its existing capacity.